The HealthEx connector for Claude, available to Pro, Max, and Ultra users in the United States, has two prerequisites before any clinical records are retrieved: identity verification powered by CLEAR, and explicit consent that the user can later revoke. CLEAR is the service HealthEx uses to confirm who the user is. HealthEx does not share biometric data or ID information with Claude.